**`/modernize-panel`**

`/modernize-panel` is the keyboard command that shows or hides the live progress pane of the code-modernization plugin for Claude Code. It can also bring up the pane for a legacy tree that nothing has analysed yet. When a workspace has nothing to show, the pane says so and names one command to type, `/code-modernization:modernize`. The related `panel` option controls automatic behavior: `command` makes the pane open only on request, and `off` gives neither the pane nor the one-row bar above the prompt.